**I'm new to tool loops with Claude. My code sends the whole conversation again after every tool call, and the requests get bigger each time. Won't that burn through my `task_budget` really fast?**

It won't. Growing payloads are normal in an agentic loop, since the client resends the full conversation with each request. The Claude API's task budget (a beta, advisory token allowance for the loop, enabled with the `task-budgets-2026-03-13` header) is reduced only by new material, which has two parts: tokens Claude generates, and content Claude hasn't seen before. A message from an earlier request in the same turn was charged when it first appeared, and resending it costs no further budget. Here "turn" means everything Claude does in response to one user message that carries no tool results, however many requests that takes.